A `tool_result` block returns a client tool's output to Claude in the Claude API. The application appends Claude's previous response as an assistant message, adds a user message holding the block, and calls the API again with the same `tools`. The final answer arrives in a `text` block. In this Python SDK code, `response` is the first reply, `tool_use` is its tool call block, and `result` is the tool's output:

```python
messages += [
    {"role": "assistant", "content": response.content},
    {
        "role": "user",
        "content": [
            {"type": "tool_result", "tool_use_id": tool_use.id, "content": result}
        ],
    },
]
followup = client.messages.create(
    model="claude-opus-5-6",
    max_tokens=1024,
    tools=tools,
    messages=messages,
)
```